**Q: We deleted the CloudFormation stack for our Enterprise Frontier Safeguards S3 bucket, then changed our minds. Can I redeploy the same template and pick the bucket again?**

Redeploying isn't enough. Deleting the stack removed the IAM roles that let Anthropic reach your customer-owned bucket, and deploying the CloudFormation template a second time doesn't bring that access back.

Contact your Anthropic account team before you select the bucket for an Enterprise Frontier Safeguards (EFS, in beta) workspace. A successful save isn't proof that access works. On Claude Platform on AWS, or with fixed role names, Anthropic skips the pre-save check of a **Draining** bucket (previously used, now on no workspace), so saving can succeed while Anthropic can't write to it.